Will the content an application sends to Claude be used for training? When that content travels through the Anthropic API, the answer depends on a single condition, which is whether the customer holds an agreement with Anthropic saying that it may be. Absent an agreement of that kind, Anthropic leaves data sent via the Anthropic API out of training.